Anthropic's cache duration measurement on Claude Fable 5.1, run August 26, 2026, priced a 20-issue triage job per session in USD:

| Setting | No pauses | 10% of turns paused 6 minutes | Every turn paused 6 minutes |
| --- | --- | --- | --- |
| 5-minute cache | $2.42 | $4.50 | $22.89 |
| 1-hour cache | $3.09 | $2.96 | $3.01 |
| 5-minute cache with keep-alive | $2.29 | $2.36 | $2.62 |

Keep-alive means a `max_tokens: 0` request on the unchanged prefix every 4 minutes.